Losses that cannot be priced appear as null on the claude-for-manufacturing pulse day record. Scrap is null without an available standard cost, downtime is null when unpriced, and each quantity left out is named with its reason in the `unpriced` list, for example "PN-4402-A scrap, unit conflict each / box12". Where the rate came from is recorded in `rate_source` as `env_variable`, `profile_confirmed`, `profile_placeholder` or `unset`, never as the rate's value. The amounts themselves sit in the required `{scrap, downtime, currency}` object named `loss_usd`.